`setup.skip` needs a temporary change when you reuse an Argo CD Application for a tunnel that replaces a compromised MCP tunnel in Claude Enterprise. Record its current value, then set:

```yaml
setup.skip: false
```

After the first successful sync, restore the recorded value and automated sync. Make the new tunnel's value changes in the Application itself and keep the Application's name, which is safe to reuse because its stack is stopped.